**Branch protection rules and Claude Tag**

GitHub branch protection rules that restrict who can merge apply to Claude as well, which makes them the way to keep Claude Tag, Claude's Slack-based teammate for repository work, from merging pull requests. Turn them on if you don't want Claude merging. Add the sentence "I do the approving and merging" to the task too, but treat it as a statement of intent: it's an instruction Claude can lose track of, not a control. Enforcement comes from the branch protection rule.